Tango, the Claude marketplace plugin for searching US government contracting data, provides four tools through its server. The listing names them in this order:

- `resolve`
- `search`
- `search_opportunities`
- `get_details`

Two of the four have "search" in their names: `search` and `search_opportunities`. The remaining pair are `resolve`, which comes first on the list, and `get_details`, which comes last.